**Q: The `financial-assistant` system prompt in the copilot-kit-ag-ui quickstart forbids calling the chart tools from repl scripts. What goes wrong if the agent does, and is the rule permanent?**

A: The rule works around a limit in version 0.0.1 of `@ag-ui/claude-managed-agents`, the adapter between Claude Managed Agents and AG-UI. When a custom tool call is wrapped in a repl script, the session parks on the repl call itself. That adapter version reads the state as unanswerable and interrupts.

So the system prompt in this anthropics/claude-quickstarts project tells the agent to call visual tools directly, never from inside repl scripts. The line is not meant to be permanent: the quickstart notes that it can be dropped once the adapter handles repl suspension.